**Hi all, first week with Go. I built a request union in the Anthropic SDK and need to fix one value buried a couple of levels down. What's the safe way?**

Use the accessor methods on the union struct. In the Anthropic Go SDK they expose the union's subproperties and return a pointer to the value if it's present, so you check for nil and then write through the pointer. With illustrative types:

```go
animal := AnimalUnionParam{
	OfCat: &Cat{
		Name: "Whiskers",
		Owner: PersonParam{
			Address: AddressParam{Street: "3333 Coyote Hill Rd", ZipCode: 0},
		},
	},
}

if address := animal.GetOwner().GetAddress(); address != nil {
	address.ZipCode = 94304
}
```

The assignment runs only when the address is present. The same accessors serve for reading a subproperty.